**Where `cma-server-admin` lives and what `bootstrap` makes**

`cma-server-admin` is the command-line admin tool that comes with a self-hosted Claude Managed Agents server. The release archive holds it at the top level, so you invoke it from that directory as `./cma-server-admin`. Its `bootstrap` subcommand creates two things for workers that you run yourself: an environment and an environment key. A worker is the process that runs an agent's built-in tools, such as `bash`. The Claude Console plays no part in creating either item for a self-hosted server.

```bash
echo "$ANTHROPIC_API_KEY" | ./cma-server-admin bootstrap \
  -base-url http://127.0.0.1:8400 -name my-env -key-file -
```